**The `kind` field of a compliance review notice**

`kind` says what kind of notice Anthropic sent. It appears on each notice from `GET /v1/compliance/review/notices` in the Claude API's beta Compliance API. It is an object, not a string, and its `type` has one of four values:

- `response_requested`: Anthropic asks you to respond to the cases in the notice's `case_ids`.
- `warning`: Anthropic warns the organization.
- `question`: Anthropic asks the organization a question.
- `action_taken`: Anthropic took an action, such as a suspension.

```json
"kind": {
  "type": "response_requested"
}
```